**What Claude sees when the filter itself crashes**

An unexpected empty result made Yusuf's token filter throw an exception. He had assumed that a failed filter would hold everything back, and he wants to know whether that is true.

It isn't. Yusuf's filter is a `PostToolUse` hook on `REPL`, the tool that runs JavaScript in Claude Code's experimental Code Mode. If the hook crashes, times out, or prints invalid JSON, Claude gets the original output. The hook should catch its errors and still print a copy of `tool_response` as `updatedToolOutput`, with placeholder text in the fields it redacts:

```json
{
  "hookSpecificOutput": {
    "hookEventName": "PostToolUse",
    "updatedToolOutput": {
      "code": "(await $`cat notes.txt`.text())",
      "result": "REDACTED",
      "stdout": "REDACTED",
      "stderr": "REDACTED",
      "toolsUsed": ["Bash"]
    }
  }
}
```

Yusuf also updates the hook to handle a `result` that is missing or `null`.